`tool_call` events, which Inference hooks send to a Claude Enterprise organization's AI security server when **Validate tool calls** is on, might skip some of claude.ai's own tools. Examples are tools that switch to a larger model, end the chat, search for other tools, supply the user's local time, read the user's own past chats and saved memory, suggest starting research or turning on web search, or list, search for or suggest connectors, plugins or skills. Each skipped call and its result remain in the conversation, so the next `prompt` event includes them, provided one follows.